**Four controls over an accessibility tree read**

Reading a page's accessibility tree in the Claude Platform's beta Messages API can be shaped in four ways: how deep the tree goes, which elements it includes, which element it starts from, and which tab it reads. Those choices map to the parameters `depth`, `filter`, `ref` and `tab_id`, in that order. None is required, and null is accepted for every one of them, so an empty input is valid. They make up the input of the browser toolset's `read_page` tool.

```json
{}
```